A finance lead spots that a departmental total looks wrong, although the log says "SQL executed successfully!" and no retry took place.

That behavior follows from how the self-improvement loop in the Claude Cookbook's Text to SQL guide (September 23, 2024) defines success. The loop executes the SQL that Claude writes and retries only when execution raises an exception. In the Python code, `execute_sql_with_feedback` reports `True` for any query that runs without error, and the loop returns at once:

```python
success, result, feedback = execute_sql_with_feedback(sql)
if success:
    print("SQL executed successfully!")
    return sql, result
```

Nothing compares the result with what the user asked. The guide cautions that a SQL query might be written correctly yet not give the right answer, or might work without being the best way to get the result. To assess quality, it builds a separate evaluation framework with Promptfoo, an open source LLM evaluation toolkit.